Asking Claude for local results is a case where an approximate location helps. For a request like that on Claude Free, Pro, Max or another consumer product, Claude may derive a city/region-level location from the user's IP address, unless the user has turned that use off. The feature involved is web search, which Anthropic gives as its example of a product feature that benefits from location data.